Priyanka inherited a five-year-old repository, and Claude Code keeps recommending a test framework that the team dropped long ago. Even new sessions do it, and she corrects it by hand every time.

Stale instructions are a likely source. Large or outdated `CLAUDE.md` files, which are memory files, consume context and can steer responses. The definitions of MCP tools do the same.

Two commands inside Claude Code help her find the weight. The `/doctor` checkup flags oversized memory files and unused extensions. `/context` shows how many tokens the MCP tools use. With those results she can read the project's `CLAUDE.md` for mentions of the old framework and decide which extensions she still needs.

Version matters for the first command: before v2.1.205, `/doctor` opened a diagnostics screen that flagged oversized memory files and subagent definitions.